**I want to trim my database tool's output and add `cache_control` before it goes back to Claude. I assume that means ditching the SDK tool runner?**

That assumption is wrong, and you can keep the runner. The Claude SDK tool runner (beta) supports result modification: you mutate the tool result before it is sent back, whether to transform the output or to add `cache_control` for prompt caching.

Error interception is covered too. With `generate_tool_call_response()` or `generateToolResponse()`, depending on your SDK's naming, you inspect the result before it returns to Claude, then stop early or handle the failure yourself. These hooks are SDK helper features, not API parameters. Save the manual agentic loop for needs such as human approval, custom logging or conditional execution.